**A UI panel that may stay empty**

A designer sketches a side panel fed by blocks from Claude's thinking feature, and the engineer building it on the Claude API raises three points. The blocks have a defined position, they stream in a defined way, and a model that lacks support will not write them at all. The panel's content thus depends on which model the application selects. The blocks under discussion are progress updates.